**Q: Wait tool, Claude API: can it take `allowed_callers` or `input_examples`?**

Neither one. The wait tool (`wait_20261101`), an Anthropic-provided client tool that belongs to async tools, is much more restrictive than most tools. Of the six optional tool definition properties, it accepts only `cache_control`, which sets a prompt-cache breakpoint at the definition.

Adding `allowed_callers`, `input_examples`, `strict`, `defer_loading` or `eager_input_streaming` to the wait tool makes the Claude API return a 400 error. This catches people because `strict` and `defer_loading` are otherwise accepted on most tools, and `input_examples` works on other client tools such as bash and the text editor. Remove those properties from the wait tool's entry and keep `cache_control` only if you want a breakpoint there.